**With `javascript_exec` disabled, Claude can't run scripts in the page, right?**

*I left that member off in my browser toolset, and my `confirm` only asks about `javascript_exec` and `file_upload`. I consider scripting closed.*

One route stays open. In the browser toolset of Anthropic's Python and TypeScript SDKs (beta), a `navigate` call whose URL starts with `javascript:` executes script in the current page, even with `javascript_exec` turned off. Your `confirm` approval callable receives it as a plain `navigate`, so one that gates just those two members and approves the rest would let it through.

The driver, your class that operates the browser, must refuse `javascript:` URLs. In Anthropic's example setup, the URL policy (the `url_policy` or `urlPolicy` check on `navigate` URLs) rejects them before `confirm` is called.